**Reading an expiry date and a fallback amount**

Fatima, an engineering director's assistant, keeps calendar notes about raised Claude spending caps, with end dates and earlier amounts typed in by hand. She asks a developer whether the data already has places for these.

It does in the example response of the Claude API's List Spend Limit Increase Requests endpoint, `GET /v1/organizations/spend_limit_increase_requests`, in the beta organization part of the API reference. There, `spend_summary.auto_raise` contains three fields:

```json
{
  "expires_at": "2019-12-27T18:11:19.117Z",
  "reverts_to": { "amount": "50000", "type": "amount" },
  "spend_limit_increase_request_id": "spend_limit_increase_request_id"
}
```

`expires_at` is a timestamp, and `reverts_to` is an object whose `amount` is a string. Next to `auto_raise`, the fields `spend_summary.scope` and `spend_summary.source` are also objects. In the example, each is `{"type": "user", "user_id": "user_01WxYzAbCdEfGhJkMnPqRsTu"}`, so the developer reads `type` and `user_id` from inside them.